The Claude Managed Agents onboarding flow consists of four steps in a fixed order: describe, agent, environment, session. First the user describes the task. Next the agent is configured with its tools, skills, model and system prompt. The environment, meaning the sandbox, is configured third. Last comes a session, which is a run of the agent. The Console quickstart follows this same arc.